**Claude API pricing that a request parameter cannot change**

Not every influence on Claude API spend can be adjusted in code. Effort, `max_tokens` and cache breakpoints are set per request, but some pricing matters are set outside the request entirely. The Claude Cookbook's cost optimization guide, dated August 9, 2026, calls this category commercial pricing and does not cover it. The examples it names are committed-use discounts and workspace spend limits.